# Runbook: from a new eval runner to a delivered result

Use this sequence when an eval runner for a Claude-powered app has just been written with the claude-api skill.

**1. Confirm the runner calls the app.** A runner that builds its own Claude API request from a system prompt and model string is measuring the wrong thing. Retries, tool wiring and context assembly all live in the app's code and must execute during the eval.

**2. Select the invocation route.** The candidates are the real entry point, the real production API or endpoint under test or mock user IDs, and a thin test-mode wrapper. Ask of each how close it is to production and whether N consecutive runs are safe; choose the closest one that is safe.

**3. Pilot once.** Run everything if the set is cheap, or a handful of inputs if it is not.

**4. Open the written row.** Look for `model`, `usage`, the trace file and each guardrail field the user chose, all present and non-trivial. A good printed score proves none of this. Anything blank or zero now stays that way across all N cases and generally cannot be recovered later, so keep fixing the runner until one row is complete.

**5. Deliver after the full run.** With `node` or `bun` available, build and share `report.html`; do not pass along raw JSON or craft an HTML page yourself. With neither installed, compute a markdown table from `results.jsonl` and list the trace file paths. Its columns are case, split and the per-variant mean of the primary metric over status-ok reps, matching what `trajectory/scores.tsv` would hold.